An online bookstore shares one Python SDK client across its whole backend. A developer recently added automatic retries for refused requests to that client, and now a review-summarizing job, which puts `fallbacks` in its requests, raises an error each time it runs.

The two settings conflict. The shared client carries `BetaRefusalFallbackMiddleware`, the Python class for client-side fallback, a beta feature that retries refused Claude Messages API requests on models you list. A request that sets `fallbacks` raises an error when it passes through this middleware. Such requests have to go out from a client with no middleware, so the bookstore keeps two clients:

```python
from anthropic import Anthropic, BetaRefusalFallbackMiddleware

retry_client = Anthropic(
    middleware=[BetaRefusalFallbackMiddleware([{"model": "claude-opus-4-8"}])],
)
plain_client = Anthropic()
```

The review job sends its `fallbacks` requests through `plain_client`, and the rest of the backend calls the beta Messages methods on `retry_client`.